Lena's Claude Code plugin works on her laptop and fails for everyone else. Its MCP server entry points at `/Users/lena/projects/my-plugin/server.js`, a path that exists on one machine only.

A plugin author can't know where the plugin will be installed, so Claude Code provides variables to use in place of fixed paths:

- `${CLAUDE_PLUGIN_ROOT}` is the plugin's install directory.
- `${CLAUDE_PLUGIN_DATA}` is a directory that survives updates.
- `${CLAUDE_PROJECT_DIR}` is usually the directory the session started in.

The server file ships with the plugin, so Lena rewrites the entry in `.claude-plugin/plugin.json` with the first one:

```json
"mcpServers": {
  "telegram": {
    "command": "node",
    "args": ["${CLAUDE_PLUGIN_ROOT}/server.js"]
  }
}
```

Claude Code substitutes the real location on each user's machine.